# Usage Credits and Monthly API Credits: Two Different Things in Claude Plans

Subscribers to Claude Max and Ultra meet two similarly named kinds of credit. Treating them as one pool leads to wrong expectations about what happens at a usage limit.

**Usage credits** are available to individuals on the paid plans Pro, Max, and Ultra. Their job is to keep Claude working once the plan's included usage limits are reached. The subscriber is not blocked; usage shifts to pay-as-you-go, consumption-based pricing.

**Monthly API credits** are included with Max and Ultra plans. They are separate from usage credits, and they do not apply to usage credits in Claude, Claude Code, or Claude Cowork.

## What this means in practice

Consider a Max subscriber who uses up the weekly limit while working in Claude Code. The monthly API credits that come with the plan won't fund continued work there. To continue past the limit, the subscriber needs usage credits, which have to be turned on:

1. Open **Settings > Usage** in the Claude account.
2. Click the toggle in the **Usage credits** section.
3. Set up a payment method if none is configured.
4. Configure spending preferences, then purchase credits.

## How the cost appears

Usage credits are billed at standard API rates, but sharing a rate with the API does not link them to monthly API credits. They are also charged apart from the paid subscription, so the bill lists them as additional charges. Anthropic may change prices and plans at its discretion.